**Q: My director wants to know what an Excel dashboard from Claude might contain before we try it on our campaign data. What does one look like?**

In Claude Academy's campaign analysis example, the Excel performance dashboard that Claude built had three parts. The Campaign Overview listed ROI (return on investment), CPA (cost per acquisition) and conversion rate by campaign, with conditional formatting that highlighted the top and bottom performers. The Channel Analysis broke performance down by channel and added cross-channel attribution insights. The Budget Optimization Model gave reallocation recommendations with their projected impact. That example drew on Q3 data from three campaigns, three channels and three customer segments.